**Q: I'm new to teaching civics and history. What supports does Anthropic's `k12-lesson-differentiation` skill consider fair for kids working below level?**

A: Its social studies reference accepts several. Sentence supports frame historical or civic analysis: "This source shows ___ because ___. This matters because ___." Tiered texts keep the same topic, essential question and questions across all tiers while varying reading complexity. Visual primary sources, such as photographs, maps and political cartoons, serve as concrete entry points before text-based sources. Graphic organizers qualify when matched to the thinking type. A reduced source set is allowed with an explicit transfer step: "Analyze this one source first, then apply the same thinking to the second source." Guided annotation frames and vocabulary word banks are also accepted.